A librarian turned taxonomist organizes the subject vocabulary for a gardening publisher's Contentful content. She maintains terms and the groupings they belong to by hand, and wonders if an AI agent connected through Claude could add and remove them.

The Contentful MCP plugin, listed in the Claude marketplace, names tools for concepts and for concept schemes. The concept tools include create_concept and delete_concept, and the concept scheme tools include create_concept_scheme and delete_concept_scheme.

Access goes through the Contentful Remote MCP App, which must be installed in a Contentful environment before the Remote MCP server can be used within it. Her space administrator can then toggle each of these four tools on or off in the Admin Dashboard without touching code, for example enabling the two create tools alone.